One Inference hook governs conversations across all Claude products in a Claude Enterprise organization, sending them to the organization's AI security server for a verdict. Coverage includes, but isn't limited to, claude.ai, Cowork, Claude Code, Claude for Microsoft 365, Claude Tag and Claude in Chrome. It holds on the web, in desktop or mobile apps, in the CLI and in Slack. File checks, the beta inspection of uploaded files, cover less: they don't reach every upload or every way content gets to Claude.